IP address entries in `mcp.allowed_hostnames` serve private Model Context Protocol (MCP) servers that self-hosted Claude Managed Agents shouldn't reach by name: those outside `10.0.0.0/8`, `172.16.0.0/12`, and `192.168.0.0/16`, or those whose DNS records you don't control. Add the address, apply the change, and put the address in the agent's MCP server URL. The server's certificate must include that address. Other allowed MCP servers can redirect requests to it, so list it only if you trust them.